**Q: New to all this. Is Claude Code a chat website I paste my code into, or something else?**

Something else. Claude Code is an agentic coding tool that lives in your terminal, the command-line window that developers use to run commands. Two parts of that description matter. "Agentic coding tool" is the kind of product it is: Claude working as an agent on coding tasks. "Lives in your terminal" says where to find it. Anthropic built Claude Code for creating software with Claude, from planning and writing through debugging and shipping.